**Q: I'm working through Claude Academy's "Claude with Amazon Bedrock" course, got to the part on defining tools with MCP, installed the SDK myself, and the very first import blows up. Did I typo something?**

Probably not. Check which version of the MCP Python SDK you installed. That course uses version 1 of the SDK, and its server code starts with this line:

```python
from mcp.server.fastmcp import FastMCP
```

Version 2 of the MCP Python SDK renamed FastMCP, so this import fails there even when it is typed correctly. Anyone setting up the course project on their own needs to keep the SDK below version 2. With pip that is `pip install "mcp[cli]<2"`, and with uv it is `uv add "mcp[cli]<2"`.